**`req.session.tokens` after a Zoom token exchange**

`req.session.tokens` holds the result of a successful exchange in the Zoom plugin's In-Client OAuth example, from Anthropic's `knowledge-work-plugins` repository. A code comment says to store tokens securely in a session, Redis or a database. The backend then deletes the PKCE code verifier and the state and returns `{ success: true }`. If the exchange fails, the response is HTTP 500 with `'Token exchange failed'`.

```javascript
req.session.tokens = {
  access_token: tokenResponse.data.access_token,
  refresh_token: tokenResponse.data.refresh_token,
  expires_at: Date.now() + (tokenResponse.data.expires_in * 1000)
};

delete req.session.codeVerifier;
delete req.session.state;

res.json({ success: true });
```